**Giving a Ruby cloud client a proxy, idle timeout or webhook key**

Developers who need to pass a proxy, a stream idle timeout or a webhook key to a cloud client in the Anthropic Ruby SDK gained that ability on 2026-12-18 with release 2.23.0. The cloud clients began accepting three option names in that version:

```
proxy
stream_idle_timeout
webhook_key
```